A food bank executive preparing for a board meeting needs to know whether a failed harvest, rising heating bills or a rule change next door will reach her pantries, and she cannot read every publication herself. At Mid-Ohio Food Collective, one developer built a recurring research environment on the Claude API for this job, Anthropic's case study reports. It scans news and publications for anything that could affect food banking. The coverage includes crop losses and overproduction of particular crops, economic conditions such as fuel and utility prices, regulatory changes in Ohio or in other states that could spill over, and environmental and technology changes. Director of Software Engineering Mark Mollenkopf said the team uses the APIs for this research on a recurring basis "so we can stay current and keep our leadership team current on conditions that could be affecting the neighbors we serve."